Managing tool context on Claude Platform means picking among four approaches, each aimed at its own source of pressure. Tool search cuts down the tool definitions loaded upfront. Programmatic tool calling reduces `tool_result` roundtrips, the exchanges that return tool output to Claude. Prompt caching lowers the token cost of definitions that are sent repeatedly. Context editing clears old `tool_result` blocks out of the history. Since the targets differ, a developer should select the approach that matches where the agent's tokens are going.